A deputy general counsel knows that her team forgets to check upcoming cancellation deadlines when deal work gets busy. She would like the list to arrive regularly without anyone asking for it.

The commercial-legal plugin in Anthropic's claude-for-legal repository includes the renewal-watcher agent for this. It runs the renewal-tracker skill on a schedule, weekly by default, and posts the "coming up" report. That report is the skill's Mode 2, which groups cancel-by deadlines in the next 90 days by urgency, and it is the agent's primary output.

The destination comes from the plugin's config file. The agent posts to the channel named under `## House style`, at the entry for where work product goes, in:

```
~/.claude/plugins/config/claude-for-legal/commercial-legal/CLAUDE.md
```

To know where the weekly report will land, she checks the channel named there.